Managed Agents support for preserved thinking is narrower than Messages API support. It is listed for the Claude API, Claude Models on Google Cloud (Anthropic managed), and Claude Platform on AWS. Five other entries name only the Messages API: Amazon Bedrock, Amazon Bedrock (bedrock-runtime), Claude Models on Google Cloud (Google managed), Microsoft Foundry (hosted on Anthropic), and Microsoft Foundry (hosted on Azure). Preserved thinking, available on select Claude models that vary by platform, determines whether a thinking block from an earlier turn can be used.